Kwabena has been asked to shut off all locally installed Claude Desktop tools for his publishing company before the end of the day. He is an Owner on an Enterprise plan and needs the exact clicks.

The control is **Block all desktop extensions**, a beta feature on Enterprise plans that needs Claude Desktop 4.29.0 or later. It turns off desktop extensions, the local MCP servers that members install, including those on the allowlist. An Owner, or a member whose custom role has **Owner access**, follows these steps:

1. Go to **Organization settings > Connectors**.
2. Turn on the **Limit the desktop extensions that your team can install on their desktop.** toggle, which enables the allowlist.
3. Select **Block all desktop extensions**.
4. In the **Block all desktop extensions?** dialog, select **Block all**.

The block reaches accounts in Kwabena's organization when Claude Desktop next gets the setting. Personal accounts aren't blocked.